**Sending Claude a picture or a file along with a tool's text**

A tool might produce a JPEG or a plain-text file as well as a sentence. The Claude API lets both go back in one `tool_result` by listing several blocks in its `content`. This result pairs text with a document:

```json
{
  "type": "tool_result",
  "tool_use_id": "toolu_01A09q90qw90lq917835lq9",
  "content": [
    { "type": "text", "text": "The weather is" },
    {
      "type": "document",
      "source": { "type": "text", "media_type": "text/plain", "data": "15 degrees" }
    }
  ]
}
```

For a picture, the second entry would be an `image` block, where `data` holds the encoded bytes:

```json
{"type": "image", "source": {"type": "base64", "media_type": "image/jpeg", "data": "..."}}
```